`fto-triage` is the freedom-to-operate triage skill in the ip-legal plugin of Anthropic's claude-for-legal repository. Its recommended next steps cover the case where a patent appears expired, abandoned or unenforceable. There, the skill says, an attorney confirms the patent's in-force status and the triage does not. An apparent lapse noted during the first pass therefore still goes to an attorney for confirmation.